**New to Managed Agents here. Which webhooks tell me whether a session is working, waiting, retrying or finished?**

Claude Managed Agents (beta) has four session status webhooks:

- `session.status_run_started`: the agent began running. It fires on every transition to `running`, so it is not limited to the first start.
- `session.status_idled`: the agent needs input, such as a tool permission approval or a new user message.
- `session.status_rescheduled`: a transient error occurred, and the session is retrying on its own.
- `session.status_terminated`: the session ended, either from an unrecoverable error or because it was archived.

Because termination has two possible causes, `session.status_terminated` does not always signal a failure. Archiving a session produces that event too.